**Q: What should Claude do when my brief has fewer photos than the Canva template needs?**

It should ask you. The social-content-engine skill in Anthropic's small-business plugin tells Claude to build the asset manifest, the list of what the designs need, slot by slot rather than one row per design, and to surface any gap explicitly. The skill's gotchas file gives this sample message:

```
The "3-product carousel" template has 3 image slots. The brief gave me
1 photo. How should I fill the other 2?

1. Reuse the same photo across all 3 slots
2. I'll send you 2 more photos
3. Pick a single-image template
```

Claude is told to wait for the owner's choice among those three options before generating, so that placeholder graphics don't ship.